**Reading meeting data from the Zoom dashboard**

An integration that pulls meeting information from Zoom's dashboard API needs a different granular OAuth scope for each kind of call. To list meetings, it uses `dashboard:read:list_meetings`, and to fetch one meeting's details it uses `dashboard:read:meeting`. Listing a meeting's participants takes `dashboard:read:list_meeting_participants`, while sharing and recording details take `dashboard:read:meeting_sharing`. All four end in `:admin` or `:master`. These pairings come from `granular-scopes.md`, the reference in the oauth skill of the partner-built Zoom plugin in Anthropic's knowledge-work-plugins repository.